A technology paper in addition to the original biology is what a researcher can gain from a cell type that can't be isolated. Developing a new isolation method fixes the immediate problem, and extending the method to a whole class of cell types upgrades the project into a better one. This case is the example of an upgrade, a fix that also improves the project, given in Phase 2 of the Adversity Response Planning skill in Anthropic's Bio-Research plugin.